After a shipping complaint, the owner of an online candle shop wants three things from Claude: the customer's record updated, a reply drafted, and a note posted to the team's channel about what went wrong. She is unsure which of these will include the customer's email address and phone number. The shared personal-data file of Anthropic's small-business plugin, small-business/shared/personal-data.md, says that customer contact details go only where the skill's step sends them. It names two places: the CRM of record, or the draft addressed to that customer. They never go into a shared channel post or an artifact meant for a wider audience. Her CRM update and reply draft may carry the contact details, and the team channel note may not.